**LLM-based compaction**

LLM-based compaction is a context management approach for Claude computer use agents in which the full conversation is summarized before it is discarded. As Anthropic describes it in its May 13, 2026 best-practices article, the summary preserves what happened, what the user asked for, what has been completed and where to resume. A few recent screenshots stay alongside the summary so the agent can see what it is currently looking at.